**Forum answer: "My hill-climb report has no diffs. Can I swap in my own HTML?"**

> I ran `/claude-api hillclimb` from the claude-api skill. A colleague's `report.html` shows each round's diff on the page, and mine has only tables and links. I plan to overwrite it with a page that includes diffs. Is that fine?

Your colleague and you are looking at the output of different builders, and overwriting the file is the one option to rule out.

The workflow picks its builder by what exists on disk. It uses `shared/evals/report/build-report.mjs`, called the full viewer, if that file is present, and `shared/evals/report/build-report-lite.mjs` otherwise. Both locations are relative to the skill's base directory, so that is where to look.

Your colleague has the full viewer. It produces one self-contained `report.html` in the flow directory with per-round diffs, trend charts, an exec-summary table and transcripts compared side by side. Your description matches the lite builder: a summary table, a row per case showing the primary metric in each round, and links to every trace file. One output is common to both, namely `trajectory/scores.tsv`.

To get diffs on a page with the lite setup, ask for them explicitly. The workflow does not offer extras unprompted. Anything beyond what the report shows, whether a chart, an on-page diff or a dashboard, is built as a separate page that sits beside `report.html` and never takes its place. The skill's report schema covers the conventions under the heading "Pages beyond `report.html`". You end up with two files in `.claude/hillclimb/<flow>/`: the standard report and your diff page.